`claude_science_enabled` is an update type in the Claude Compliance API. It records a change to the setting that turns the standalone Claude Science desktop app on or off for the organization. The entry belongs to the `updates` array of a `ClaudeOrganizationSettingsUpdated` activity from `GET /v1/compliance/activities`, and its `current_value` and `previous_value` are boolean or null.

```json
{
  "type": "claude_science_enabled",
  "current_value": true,
  "previous_value": false
}
```